**Installing a plugin without the details screen or a reload**

A newly installed plugin began loading into Claude Code sessions that were already open, with no question and no wait for `/reload-plugins`, in the release of December 7, 2026 (version 2.1.339). Installation itself also lost a step in that release. Rather than bringing up the details screen, the typed command performed an immediate install, and the scope it used was user scope. The form of the command that changed is:

```
/plugin install <name>@<marketplace>
```